**Memory stores in Managed Agents: agent config or session? And at what point?**

Session, and only when you create it. A Claude Managed Agents memory store (public beta) is a collection of text documents that persists across sessions, and it is attached as an entry in the session's `resources[]` array, the same array that holds `file` and `github_repository` resources.

The timing is strict: `sessions.resources.add()` does not accept `memory_store`, so a store can't join a session that already exists. Work out which stores a session needs before calling `client.beta.sessions.create` in the Python SDK. Attaching is a session call, so it uses the `managed-agents-2026-04-01` beta header, while calls on the store itself use `agent-memory-2026-07-22`.